Staff at a ticketing company move between jobs every season. The operations analyst wants a script that shows who holds a given level of access, grants it to newcomers and takes it back from one person at a time.

Role membership in the Zoom Contact Center API is managed under `/contact_center/roles/{roleId}/users`. The Zoom plugin for Claude, in the anthropics/knowledge-work-plugins repository, lists three operations for it:

```
GET    /contact_center/roles/{roleId}/users            getRoleUsers
POST   /contact_center/roles/{roleId}/users            assignRoleUsers
DELETE /contact_center/roles/{roleId}/users/{userId}   deleteRoleUser
```

GET lists the users of a role, and POST on the same path assigns the role. Unassigning uses DELETE on a longer path that carries both the role's ID and the user's ID. The analyst prefixes each path with `https://api.zoom.us/v2` and looks up the scopes per operation on Zoom API Hub.